# Timeline: what the Claude Console shows after a customer-billed request

With Linked billing, a beta feature of Claude Platform OAuth, an operator can send a Claude API request that a linked customer's organization pays for. The response to a successful request looks like any other and says nothing about the payer, so the evidence is in the Claude Console. It arrives in stages.

**Before looking at money.** Confirm the connection first. The OAuth app's **Overview** tab has a **Linked customers** list, where the customer should appear with the connection ID that the back end stored. On the operator's User profiles page, the profile should read **Linked**, although only members with the Admin role see that label.

**Within about a minute.** The customer's Linked platforms page (https://platform.claude.com/keys/linked-platforms) shows the app's spend this month against the customer's cap. This is the earliest sign of who paid. The page belongs to the customer's organization, and only its members with the Admin or Billing role can open it.

**About once an hour.** The operator's User profiles page (https://platform.claude.com/customers/user-profiles) refreshes. An individual request can still take a few hours to appear. Once it does, **Requests** and **Tokens** include it, while **Your spend** stays the same, since the customer paid.

**Every few hours.** The app's cost and usage for the month update on the customer's Linked platforms page.

Because of these different rates, the figures can disagree for a while. Five minutes after a test request, it is normal to see movement against the cap while the monthly cost and usage, and the operator's token counts, haven't changed yet.